An engineering manager at a small AI company finds that her developers spend much of each month chasing failures instead of shipping features, and new clients wait a week to go live. She looks for a peer that measured what changed after adopting a different model.

Vambe, a Chilean startup building conversational AI for mid-sized Latin American businesses, reported figures for both. According to its Claude Platform case study, with Claude the engineering team's debugging time dropped from 40% of its workload to 10%, which freed 120 hours per month for feature development. Customer onboarding, the time to get a new business set up on the platform, fell from seven days to three days. Both numbers describe Vambe's own team and customers.